Ctrl+O, PgUp, PgDn and End control what the terminal view of `ant beta:sessions connect` displays for a Claude Managed Agents session.

- Ctrl+O shows or hides detail: tool inputs and results, token usage, and status events.
- PgUp and PgDn scroll, and scrolling up pauses live following.
- End resumes following.

Launching this command of Anthropic's `ant` CLI with `-v` or `--verbose` opens the view with the detail already expanded.